# One Clock for a Whole Team of Claude Agents

A lead-and-helpers team is a multi-agent setup in which a lead Claude agent spawns helper agents to work on parts of a task in parallel. Left alone, such a team favors thoroughness over speed, because no agent knows how long the person has been waiting. The Claude Cookbook notebook "Multi-agent teams under latency pressure and budgets" (published September 18, 2026, in Python on the Messages API) addresses this with a single shared clock that every agent sees before every turn, as a short line such as `[elapsed 252s]`.

Pacing then changes through one of two additions. The first is a latency budget written on the clock line. The second is latency pressure, a single sentence stored as `TIME_MATTERS`:

> Time matters here: do not spend time that can be avoided, and the earlier a correct result is obtained, the better.

When pressure is switched on, this sentence closes the lead's task prompt and also closes each helper's brief.

The clock belongs to the team and not to any one agent. In the notebook's published smoke test, the lead began at `[elapsed 0s]` and spawned four helpers at 4s. Each helper's first clock line was `[elapsed 4s]`, the team's elapsed time, rather than a fresh `0s`.

The notebook defaults to `claude-fable-5-1`. The approach has not been fully tested on Claude Opus 5 and earlier models, so its effect may vary there. The code is offered as a starting point for your own experiments with latency incentives. The orchestration underneath it (message hub, messaging tools, spawn tools, agent loop) is covered in the Async multi-agent orchestration cookbook.